**Q: My agent needs two tools. If I pass `--tool` twice to `ant`, won't the second one overwrite the first?**

It won't. In Anthropic's `ant` CLI for the Claude API, repeatable flags build arrays: every `--tool`, `--event` or `--message` appends one more element. Two `--tool` flags on the beta command `ant beta:agents create` therefore produce a two-element tools list:

```sh
ant beta:agents create \
  --name "Research Agent" \
  --model '{id: claude-opus-5-6}' \
  --tool '{type: agent_toolset_20260401, default_config: {permission_policy: {type: auto}}, configs: [{name: web_fetch, enabled: true}, {name: web_search, enabled: true}]}' \
  --tool '{type: custom, name: search_docs, description: Search the docs, input_schema: {type: object, properties: {query: {type: string}}}}'
```

The first element is the `agent_toolset_20260401` toolset, and the second is a custom tool named `search_docs` whose input has a string property called `query`. Each flag value describes a single element, written here in relaxed YAML with unquoted keys.